Publishing someone else's physical address, email address or other private information without that person's explicit permission counts as unacceptable behavior, and so does harassment in public or in private. The same is true of trolling, insults, derogatory comments, personal or political attacks, sexualized language or imagery, and any kind of sexual attention or advances. A broader item adds conduct that "could reasonably be considered inappropriate in a professional setting." This list of examples belongs to the Code of Conduct of the claude-tag-plugins repository, which Anthropic hosts on GitHub as anthropics/claude-tag-plugins.